A search index over Claude's cloud sessions finds words near the start of long tool outputs but misses words further down. The publisher's developer feeds it from the Compliance API's remote session messages endpoint for Claude Enterprise organizations, using default settings.

Two parameters cap the bytes returned for each tool block: `tool_use_input_max_bytes` for tool call inputs and `tool_result_max_bytes` for results. Both default to 10,000 bytes. Passing `-1` requests the server maximum, about 1 MiB for each string:

```bash
curl --fail-with-body -sS -G \
  "https://api.anthropic.com/v1/compliance/apps/sessions/remote/cse_01WpQrStUvXyZaBcDeFgHjK6/messages" \
  -H "x-api-key: $ANTHROPIC_COMPLIANCE_ACCESS_KEY" \
  -H "anthropic-version: 2026-10-21" \
  --data-urlencode "tool_use_input_max_bytes=-1" \
  --data-urlencode "tool_result_max_bytes=-1"
```

The value `0` does not mean unlimited. The endpoint rejects it with 400 Bad Request, so `-1` is the value that gets the most content.